Two engineers on a news-digest product disagree about a piece of old Python code. It detects when Claude's work stops partway through a server-side tool run and sends the conversation again to keep it going. One wants to delete it; the other remembers that it was once needed.

The installed version of the `anthropic` package settles the question. The stop in question is `stop_reason` equal to `pause_turn`, which appears when a server-side tool reaches its iteration limit. From `anthropic` 1.1.0, the beta tool runner, `client.beta.messages.tool_runner(...)`, resumes `pause_turn` by itself. Earlier releases do not.

On 1.1.0 or later, the team can leave resumption to the runner. On an older release, the handling is still needed until they upgrade. A hand-written loop outside the runner handles the pause by appending the assistant turn and re-sending:

```python
if response.stop_reason == "pause_turn":
    messages.append({"role": "assistant", "content": response.content})
    continue
```